`POST /v2/users/{userId}/meetings` is the Zoom REST API call that can create a meeting with pre-assigned breakout rooms, as shown in the Breakout Rooms reference of the Zoom plugin for Claude. The body sets `settings.breakout_room` with `"enable": true` and a `rooms` array, where each object has a `name` and a `participants` list of email addresses.

```json
{
  "topic": "Team Workshop",
  "type": 2,
  "settings": {
    "breakout_room": {
      "enable": true,
      "rooms": [
        {
          "name": "Team Alpha",
          "participants": ["user1@example.com", "user2@example.com"]
        },
        {
          "name": "Team Beta",
          "participants": ["user3@example.com", "user4@example.com"]
        }
      ]
    }
  }
}
```

Pre-assigned rooms are not opened automatically. The host must open them manually when the meeting starts, and no REST API exists to auto-open them.